**Worked example: adding an Amazon Bedrock Guardrail to Claude Code**

A platform engineer wants content filtering on Claude Code sessions that run through Amazon Bedrock. The team's models resolve to `us.` cross-region inference profiles, and the team doesn't use a Claude apps gateway. Amazon Bedrock Guardrails is the feature that supplies this filtering.

First, she opens the Amazon Bedrock console, creates a Guardrail, and publishes a version. Because the team uses cross-region inference profiles, she also enables Cross-Region inference on the Guardrail.

Next, she connects it to Claude Code. With no gateway involved, two Guardrail headers go into the Claude Code settings file through `ANTHROPIC_CUSTOM_HEADERS`, separated by `\n`:

```json
{
  "env": {
    "ANTHROPIC_CUSTOM_HEADERS": "X-Amzn-Bedrock-GuardrailIdentifier: your-guardrail-id\nX-Amzn-Bedrock-GuardrailVersion: 1"
  }
}
```

She replaces `your-guardrail-id` with her Guardrail's identifier, and the second header carries the version. A team that does route through a Claude apps gateway can apply a Guardrail too, but it follows the gateway's own procedure rather than this settings entry.

Finally, she tells the developers what a block looks like. If the guardrail stops a response partway through, the text that has already streamed remains in place. The reply then ends with the message configured on the guardrail for blocked responses.